**I assumed Cirra AI Salesforce Admin was nothing more than a connector to their server. Is there anything else in it?**

There is more than the connector. Besides the Cirra AI connector to mcp.cirra.ai, the Claude marketplace listing for Cirra AI Salesforce Admin shows six skills and one hook. The skills are sf-apex for Apex code, sf-audit for org audits, sf-cms for Salesforce CMS content, sf-data for data and SOQL queries, sf-diagram for architecture diagrams, and sf-experience-cloud for Experience Cloud sites. The hook is PreToolUse, which the listing describes with the words "Runs before a tool call".